`allowedMcpServers`, `deniedMcpServers`, `allowManagedMcpServersOnly`, and `managedMcpServers` are the managed settings keys for MCP server control in Claude Code, and a deployed `managed-mcp.json` file is another way to exercise it. With these controls an administrator can restrict which MCP servers users add or connect to, deploy a fixed set of servers, or provide remote servers to every user alongside the servers users set up themselves.